**Virtual desktops that reset at sign-out**

Some virtual desktop infrastructure resets a Windows desktop whenever its user signs out. If Claude Desktop for Claude for Government is going onto desktops that behave this way, confirming nested virtualization for Cowork (Claude Desktop's agentic workspace) is not the only preparation. The administrator should also keep each user's Windows profile.